A missing remove option is a sign of who controls the add-in. If you look for Claude under Manage your apps, or in the Add-Ins for Outlook dialog, and see no way to remove it, then your administrator manages Claude for Outlook. The next step is a request to that administrator, who can take it away.